**`--resume` and the previous `--agent` value**

The `--resume` flag in Claude Code continues a previous conversation. Claude Code 2.1.32, released on February 5, 2026, updated it so that, by default, it re-used the value that had been specified with `--agent` in that previous conversation. This re-use was described as the default behavior of `--resume`.